`/tasks` in Claude Code, Anthropic's agentic coding tool, gained four kinds of entry in version 2.1.329: the current session's scheduled tasks, `/loop` wakeups, the goal, and the forks of the current conversation. Pressing x stops one of them, after Claude Code asks first. The same release changed the `/tasks` header and the footer's background count to a single number covering shells, monitors, MCP calls, agents, workflows and scheduled tasks.